**Q: The Zoom Cobrowse script is on my customer page now. How do I actually set it up and get something I can attach listeners to?**

Call `ZoomCobrowseSDK.init(settings, callback)`, as the customer support co-browsing guide in the Zoom plugin (anthropics/knowledge-work-plugins) does. The first argument is a settings object, which in the guide holds annotation and masking options. The callback receives an object with `success`, `session` and `error`. When `success` is truthy, the guide attaches event listeners to `session` and saves it in a variable named `sessionRef`, so a later click handler can start the cobrowse session from it.

```javascript
let sessionRef = null;

ZoomCobrowseSDK.init(settings, function({ success, session, error }) {
  if (success) {
    sessionRef = session;

    session.on("agent_joined", () => {
      console.log("Support agent connected");
    });
  }
});
```